# Verification events in the Compliance API activity feed

Anthropic's Compliance API lists an organization's activities at `GET /v1/compliance/activities`. Each entry in the `data` array has a `type` that names the event and determines which other fields come with it. Four of those types describe the Verification Portal and verification programs.

## Linking and unlinking accounts

`verification_portal_account_linked` appears when an account is linked to the organization in the Verification Portal. Its counterpart, `verification_portal_account_unlinked`, appears when an account that had been linked there is unlinked from the organization.

Both activities name the account in `account_id`. That string holds one of three things: an AWS account ID, a Google Cloud project number, or a user profile ID such as "uprof_01HX...". A second field, `account_type`, gives the kind of account:

- `"aws_account"`
- `"google_cloud_project"`
- `"unspecified"`
- `"user_profile"`

Values may be added to `account_type` over time, so these four are not a closed set.

## Applying to a program and filling its roles

When an organization applies to a verification program, the feed records `verification_program_application_created`. The string field `program_slug` says which program the application was for.

`verification_program_role_invite_sent` records that a person was invited by email to hold a role in the organization's verification program. It has `program_slug` too, here naming the program that the role belongs to. Its `role` field is `"accountable_officer"` or `"unspecified"`, and further roles may be added over time.

## Shared fields

All four activities include an `actor` and may include `id`, `created_at`, `organization_id` and `organization_uuid`. The last two can be null.